Dana is an Owner of her agency's Claude organization on the Team plan. The agency has decided that nobody should use the live simulated-phone view in Claude Code Desktop for now, and she would rather flip one switch than visit each Mac.

On Team and Enterprise plans, an Owner who sees the **Mobile simulators** toggle can do exactly that. Dana goes to **Organization settings > Claude Code** at https://claude.ai/admin-settings/claude-code and turns the toggle off. This disables the iOS Simulator pane, a public beta feature on macOS, along with Claude's simulator tools, for the whole organization. She then has members quit and reopen Claude Desktop so the change applies right away.

One limit matters for her plan: the toggle doesn't stop shell commands. Claude can still run commands such as `xcodebuild` and `xcrun simctl` while it is off.